**If a Claude Tag credential is read-only, Claude can only read data with it, right? I was counting on that to stop writes to our CRM.**

No, and you shouldn't count on it. In the Claude Tag API, which is in beta and limited to Claude Enterprise organizations, the `read_only` flag on a Bundle credential is about your API access to the credential record. When it's `true`, the API can read the credential but can't update or delete it. The flag doesn't describe what Claude can do.

So `read_only: true` is no promise that Claude's requests to your CRM are limited to reads. To restrict what the secret allows, limit its permissions at the CRM itself.